`from`, the held checkpoint's tree size on the consistency endpoint of the Access Transparency transparency log (beta), has two edge cases. When it equals the latest checkpoint's tree size, `GET /v1/compliance/transparency_log/consistency` returns the empty proof. When the checkpoint you hold has tree size 0, no consistency proof is needed, since every log extends the empty log. Adopt the latest checkpoint directly in that case. Sending a `from` below 1 returns `400`.